**Updating the state file only works if it exists**

On fresh EFS or a first-ever run there is no `agent_state.json`, and a function that only edits an existing file does nothing in that case. This was the weakness of the first attempt to stop a leftover "pause" state from ending new sessions of the long-horizon coding agent demo, as recorded in LEARNINGS.md of the archived repository anthropics/riv2025-long-horizon-coding-agent-demo. That attempt placed this call ahead of the subprocess start:

```python
_set_agent_desired_state("continuous")
```